**My incremental chat export syncs on `updated_at`, so it should pick up every change. Yet someone edited a cost code tag and my copy stayed stale. What did I miss?**

Syncing on `updated_at` isn't enough for tags. In the Claude Enterprise Compliance API, changing a tag on a claude.ai chat might leave the chat's `updated_at` untouched, so an export driven by that timestamp can skip the edit.

To follow tag changes, read the `claude_chat_tags_updated` activity in the Activity Feed. Be aware of one gap: moving a chat into or out of a project doesn't record that activity. The move still affects what you see, because `tags` is `{}` while a chat is in a project and holds the chat's own tags again once it leaves.